When a JWT's `aud` claim is an array of three strings, a single exact match among them satisfies the check in a Claude Platform Workload Identity Federation rule. That check needs company, though. To guard against rules that accept all of an issuer's tokens, Anthropic rejects a `match` block unless it sets at least one of `condition`, `claims` or `subject_prefix`. The matcher that reads `aud`, and cannot stand alone, is `audience`.